**Telling Claude what makes a sample output good**

A sample output shows Claude a good result, and a short sentence of reasoning can point out which of its qualities matter. In a prompt that generates meal plans for athletes, those qualities might be structure, detail and fit with the athlete's goals. The sentence follows the sample directly, once the tag around the ideal answer has closed:

```
</ideal_output>
This meal plan is well-structured, provides detailed information on food choices and quantities, and aligns with the athlete's goals and restrictions.
```

Including such reasoning when possible improves results, and the practice is called adding context to examples.